**`egress.mode: gateway`**

Setting `egress.mode` to `gateway` in `cma-values.yaml` turns on the sandboxes' side of `cma-egress`, the egress gateway of self-hosted Claude Managed Agents on Kubernetes. A `gateway` block goes beside it. `serviceIP` takes the Service-range IPv4 address chosen for the gateway, `serverService` and `serverEgressService` name the server's two Services, and `apiServerCIDRs` holds the cluster's API endpoint. Other `egress` values in the file stay as they are.

```yaml
egress:
  mode: gateway
  gateway:
    serviceIP: 34.118.224.53
    serverService: cma-server
    serverEgressService: cma-server-egress
    apiServerCIDRs:
      - 203.0.113.10/32
```

The Service names shown are those of a new install.